Which models belong in the bake-off? A developer at a furniture resale marketplace plans to compare Opus, Sonnet and Haiku models on an agent that reasons between listing lookups, and needs exact IDs for her Python test harness.

The feature is thinking across tool calls on the Claude API, which is stable. Anthropic's tutorial on it lists these models from the three families as supported:

```python
OPUS = [
    "claude-opus-5-6", "claude-opus-5-5", "claude-opus-5",
    "claude-opus-4-8", "claude-opus-4-7", "claude-opus-4-6",
    "claude-opus-4-5-20251101",
]
SONNET = [
    "claude-sonnet-5-6", "claude-sonnet-5-5",
    "claude-sonnet-5", "claude-sonnet-4-6",
]
HAIKU = ["claude-haiku-5-5", "claude-haiku-4-5-20251001"]
```

That makes seven Opus, four Sonnet and two Haiku models. Two IDs end in a date, `claude-opus-4-5-20251101` and `claude-haiku-4-5-20251001`. The tutorial's own code runs on `claude-opus-5-6` with adaptive thinking, so that is the worked starting point. Fable and Mythos models are on the supported list as well.